A Terraform plan that shows an update to an external key's KMS settings can still fail at apply time with the Anthropic provider. The API refuses the change as soon as any workspace, whether active or archived, lists the key as its `external_key_id`, so edits work only before that point. For a Google Cloud key, the provider and `key_name` are never changeable, and with `platform = "aws"` (Claude Platform on AWS) the key is replaced rather than updated. These rules govern the `provider_config` argument of `anthropic_external_key`.